The team behind a code review bot is debating a move to Claude Fable 5.2. One engineer circulates a link about Claude Fable 5, and another suspects it describes a different release. They need to know what each model can do, what changed in the API, and its availability.

Claude Platform documents the two releases on separate pages. Capabilities, API changes and availability for Claude Fable 5.2 and Claude Mythos 5.2 are on the What's New in Claude Fable 5.2 page:

```
https://platform.claude.com/docs/en/models/fable-5-2/whats-new-fable-5-2.md
```

Capabilities, API changes and availability stages for Claude Fable 5 and Claude Mythos 5 are on the Introducing Claude Fable 5 page:

```
https://platform.claude.com/docs/en/about-claude/models/introducing-claude-fable-5.md
```

Since the team is targeting 5.2, the first link is the one for their decision. Each page also covers the Mythos model with the matching version number.